`disableWindowsBashCommandSplit` in Claude Code is a Boolean that defaults to `false` and is allowed only in managed settings, meaning the settings an organization deploys. It applies on Windows and requires Claude Code v2.1.319 or later. With `true`, Claude Code passes a long Bash command as a single argument, where it can be truncated. With `false`, the key doesn't stop Claude Code from splitting the command; when a split happens, Git Bash reassembles the command before running it.

```json managed-settings.json
{
  "disableWindowsBashCommandSplit": true
}
```